Three forum posts and a chat thread each describe different things that break when the Anthropic Python SDK package moves from 0.x to 1.x. The engineer responsible for a real-estate listing translator has pasted them into one checklist and does not know which items to believe.

The list to trust is the SDK's major-version upgrade guide. This guide is kept in the SDK's own GitHub repository, and it is the authoritative change list for upgrading the SDK package itself across a major version. Its subject is the package, not a move from one Claude model to another.

For Python 0.x to 1.x, the guide is at `https://github.com/anthropics/anthropic-sdk-python/blob/main/MIGRATION.md`. The engineer replaces the pasted checklist with that guide, which gives the breaking changes with before/after code, the new minimum Python version, and the upgrade command.